**Q: My Claude Code plugin ships a language server that takes ages to boot on a big repo. How should I set the timeouts?**

Leave `startupTimeout` out of the server's entry, whether that entry lives in `.lsp.json` at the plugin root or under the `lspServers` manifest key. Then raise `requestTimeout` so that it's longer than the time your server needs to answer the initialize request. The value is in milliseconds, and when you don't set it, requests time out after `60000` milliseconds, or one minute. For a server that needs about 90 seconds to initialize, an entry like this gives it room:

```json
{
  "gopls": {
    "command": "gopls",
    "args": ["serve"],
    "extensionToLanguage": { ".go": "go" },
    "requestTimeout": 120000
  }
}
```